**`client.beta.organization.rbacGroups` (Anthropic TypeScript SDK, beta)**

`client.beta.organization.rbacGroups` manages an organization's RBAC (role-based access control) groups. On this beta resource of the Anthropic TypeScript SDK, `create` sends POST /v1/organizations/rbac_groups, while `retrieve` sends GET and `update` sends POST to /v1/organizations/rbac_groups/{rbac_group_id}; the three return `BetaRBACGroup`. `list` sends GET /v1/organizations/rbac_groups and returns `BetaRBACGroupsPageCursor`. `delete` sends DELETE /v1/organizations/rbac_groups/{rbac_group_id} and returns `BetaDeletedRBACGroup`.

```ts
client.beta.organization.rbacGroups.create({ ...params })
client.beta.organization.rbacGroups.retrieve(rbacGroupID)
client.beta.organization.rbacGroups.update(rbacGroupID, { ...params })
client.beta.organization.rbacGroups.list({ ...params })
client.beta.organization.rbacGroups.delete(rbacGroupID)
```